**`anthropic.NewClient` options that keep `X-Api-Key` in Go**

`anthropic.NewClient` takes two options that together send the Claude API key in `X-Api-Key`, for a proxy that reads it there. The Go SDK for API version `2026-10-21` otherwise uses `Authorization: Bearer <key>`.

```go
client := anthropic.NewClient(
	option.WithHeader("X-Api-Key", apiKey),
	option.WithHeaderDel("Authorization"),
)
```

The first option sets the header, and `option.WithHeaderDel` keeps a key found in `ANTHROPIC_API_KEY` from going out as well. `environments.WorkPoller` and `environments.EnvironmentWorker` are given their own key, so a hand-set `X-Api-Key` is left out of their requests.